A QA analyst named Lena notices that her policy chatbot passes every easy test, and she suspects it only spots words like "refund" and repeats the nearest paragraph. Guidance for harder tests appears in the Claude Cookbook recipe "Generate synthetic test data for your prompt template" (August 2024), a Python notebook using the Claude API and `claude-sonnet-5-5`. In its example planning output, where Claude reasoned about test values before writing them, a good question for a policy-grounded support bot needed information from more than one policy section and had a wrinkle, such as an item bought on sale or a return outside the window. Such a question checks whether the bot reads the policies carefully instead of just matching keywords. Lena can edit the notebook's planning text to ask for both properties, then evaluate her bot's prompt on the generated cases.